`budget_tokens` is the field that sets a manual thinking budget for extended thinking in the Claude API. It is spelled `budgetTokens` in the Java and PHP SDKs and `BudgetTokens` in the C# and Go SDKs. Claude 4.7 and later models don't accept it: the API responds with a 400 error. Requests to those models need to move to adaptive thinking, `thinking: {type: "adaptive"}`, where Claude determines how much to think.